The Anthropic Workspace at Yusuf's podcast network existed before anyone there used Terraform. He wants to bring it under Terraform's management without creating a second one.

The `anthropic_workspace` resource of the Anthropic Terraform provider supports import with the `terraform import` command:

```shell
terraform import anthropic_workspace.example_workspace '<workspace_id>'
```

Here `example_workspace` is the resource's name in the configuration, and `<workspace_id>` stands for the ID of the existing Workspace.

The resource also has four read-only String attributes, which Yusuf can read but not set:

- `id`, the ID of the Workspace
- `created_at`, an RFC 3339 datetime for when it was created
- `archived_at`, an RFC 3339 datetime for when it was archived, or `null` if it is not archived
- `compartment_id`, the identifier of its encryption compartment